**Q: I'm new to iOS web views and a bit lost. Following the Zoom plugin for Claude and its virtual-agent skill, what do I build first, before anything loads?**

Start with two objects: a `WKWebViewConfiguration` and a `WKUserContentController`. Creating them is step one of the iOS WKWebView lifecycle in the virtual-agent skill of the Zoom plugin, a partner-built plugin in Anthropic's knowledge-work-plugins repository.

Step two is adding user scripts, which the lifecycle says serve two purposes: context injection and bridge handlers. Both steps come ahead of registering message handlers (step three) and ahead of pushing or presenting the webview controller with the campaign URL (step four).